Joel Hron's team at Thomson Reuters settled on four things a model must do before the company trusts it, as reported in July 2026. First, as part of the CoCounsel Legal system (the company's legal AI platform), it must check its own citations before presenting findings to a human for final review. Second, it must hold steady across long chains of tool calls, with good context management. Third, it must bring a human into developing the work product instead of one-shotting an answer. Fourth, it must free up time for work the team previously lacked bandwidth to tackle.